A plant controller notices that one line of housings keeps winning orders while margins shrink, even though every quote looked healthy on paper.

The gap she sees is why the `customer-inquiry-intake` skill in Anthropic's Claude for Manufacturing plugin deliberately scores its bid/no-bid recommendation on actual cost, not standard cost. Standard cost is what a job was planned to cost. Actual cost on a closed work order is what it did cost, and that number says whether the last job of this kind made money.

The skill's reference gives an illustration: a part family that consistently runs 30% over standard is one the plant loses money on every time it wins, and the standard cost will never say so. The skill therefore draws its comparable prior jobs from closed work orders in the ERP, either NetSuite or Infor M3.